**Q: Should I create a Claude project for every question I ask, or is that overkill?**

For a one-off question, it's overkill. A Claude project is most valuable when the work is ongoing. Three signs suggest that one is worth setting up:

- You return to the same reference materials, such as meeting notes, survey results, reports or historical data.
- You have consistent requirements for Claude's responses, such as always using formal language, always citing sources or always following your template.
- Several people should work from the same foundation. Sharing a project requires a Claude for Work plan (Team or Enterprise).

If you summarize survey results every month in the same format, that recurring workflow fits a project well.